Smaller compiled programs were the aim of two Anthropic Go SDK (anthropic-sdk-go) changes in December 2026. First, version 2.23.0 on 2026-12-16 cut by 59% the binary size overhead that the SDK adds, a figure that applies to basic programs. Two days later, version 2.25.0 (2026-12-18) gave Vertex users a function aimed at smaller binaries, `vertex.NewClient`.